**Keeping a conversation valid after a fallback**

Once a Claude API conversation has a `fallback` block in its history, later requests that include the block depend on the API accepting it. That block is produced by server-side fallback, the beta feature for retrying refusals on a different model. Dropping the beta midway yields a 400 error containing `Input tag 'fallback' found using 'type' does not match any of the expected tags`. To avoid this, attach `server-side-fallback-2026-07-01` to each request throughout the conversation.